An event-type subscription acts as a filter on a Claude Managed Agents webhook endpoint. Each subscription names one `data.type` value, the field in the payload that identifies the kind of event, and Anthropic delivers only the types on the endpoint's list. An endpoint subscribed to `session.status_idled` alone therefore never sees `vault_credential.refresh_failed`. Endpoints and their event types are registered in the Console under Manage -> Webhooks.